# The shape of the V2 session API in the TypeScript Agent SDK

The V2 session API was an experimental design in which each conversational turn was a separate send-then-stream cycle. Agent SDK 0.2.x is the last line that includes it; version 0.3.142 removed its functions and types, and `query()` is the supported API. Reading its types is still useful when maintaining older code.

At the center was one object, the session:

```typescript
interface SDKSession {
  readonly sessionId: string;
  send(message: string | SDKUserMessage): Promise<void>;
  stream(): AsyncGenerator<SDKMessage, void>;
  close(): void;
}
```

The signatures show the division of work. `send()` resolves with no value, so the reply doesn't come back from it. The reply arrives through `stream()`, an async generator of `SDKMessage` values that is consumed with `for await`. `sessionId` can be read but not assigned, and `close()` ends the session. A new session for a multi-turn conversation came from `unstable_v2_createSession(options)`, where `options` included a `model` string and could carry additional options.

Single-turn queries had a shortcut that handed back no session object. `unstable_v2_prompt()` took the prompt string and the same kind of options, and returned a `Promise<SDKResultMessage>`:

```typescript
import { unstable_v2_prompt } from "@anthropic-ai/claude-agent-sdk";

const result = await unstable_v2_prompt("What is 2 + 2?", {
  model: "claude-opus-4-7"
});
if (result.subtype === "success") {
  console.log(result.result);
}
```

The small surface came with gaps. V2 lacked some V1 features: forking a session through the `forkSession` option required the V1 SDK, and so did certain advanced streaming input patterns.